**Sizing exercise: three internal MCP servers on two hosts**

*Problem.* An engineering group operates three MCP servers in a private network: one for build status, one for a parts catalog and one for a team wiki. It wants Anthropic's back end to reach all three without opening an inbound port, and it wants to run on two hosts for availability. How many tunnels, containers and hostnames does a simple design involve?

*Prerequisite.* The fitting feature is MCP tunnels on Claude Platform. It is in research preview, so the group starts by requesting access. An organization working in Claude Enterprise would consult the separate MCP tunnels documentation for that product.

*Hostnames.* Each server behind the tunnel is called an upstream MCP server, and each upstream is exposed as one subdomain under the tunnel domain. Three servers mean three subdomains.

*Tunnels.* One tunnel can front all three. The proxy, Anthropic's routing component, sends every request to the upstream that matches its hostname. It has two further jobs: terminating inner TLS, the encrypted session that begins at Anthropic's back end, and validating that upstream IPs are inside an allowed range. The group should make sure that the addresses of all three servers fall in that range.

*Containers.* A tunnel stack consists of two containers, the proxy and the cloudflared connector. One stack serves one tunnel and may be replicated across hosts, so two hosts give two proxies and two cloudflared containers. If the group chooses programmatic access for credentials, the setup component also runs alongside the stack to provision them.

*Answer.* The design has one tunnel, one stack replicated on two hosts, and three subdomains.